**Q: A colleague told me "cut costs" is plain enough that the ib-check-deck terminology file leaves it alone. True?**

No. The IB Terminology Reference, which belongs to the ib-check-deck skill of the pitch-agent plugin in the GitHub repository anthropics/financial-services, lists "cut costs" as casual wording. Its standard for investment banking (IB) materials is "implement cost optimization" or "drive operational efficiencies". The matching phrase on the profit side, "make more money", becomes "enhance profitability" or "drive margin expansion". The same table also treats "help with" as informal and replaces it with "support" or "facilitate".